The owner of a recipe app asks a coding agent to set up a Claude Managed Agents agent from a file. The command prints a list of changes and ends, but nothing is created.

This is how `ant apply` (Anthropic CLI, `ant` 2.18.0 or later) behaves without a terminal, as in a coding agent's shell: it prints the plan and exits. It applies only with `--yes`. That flag is the user's approval, so the coding agent shows the dry-run plan first and adds the flag once the owner says go ahead.

```sh
ant apply --dry-run -v agents/recipes.md
ant apply --yes agents/recipes.md   # after the owner approves
```

The plan also covers whatever `claude-lock.json`, the record of applied resources, already tracks, not just the file passed. If it would create or change anything the coding agent did not write, the agent stops and asks.